**Q: I filtered on `mcp_directory_server_created` to see which MCP servers were added to our org, but the results don't match. Wrong filter?**

Yes, you want `mcp_server_created`. The Claude Compliance API's `GET /v1/compliance/activities` feed keeps two separate families for MCP (Model Context Protocol) events.

Servers in your organization use `mcp_server_created` (added), `mcp_server_updated` (configuration updated) and `mcp_server_deleted` (removed). A related type, `mcp_tool_policy_updated`, is recorded when the permission restriction for an MCP tool is set or cleared.

The `mcp_directory_server_` types track your organization's own MCP directory listing: `mcp_directory_server_created` for a draft listing, `mcp_directory_server_updated` for changes, `mcp_directory_server_published` for publishing the approved listing, and `mcp_directory_server_deleted` for deleting it.